`last_error` and `last_error_at` in the `anthropic_telemetry_destination` data source of Anthropic's Terraform provider record the message and time of the most recent failed delivery to an OpenTelemetry destination. They always change together, and a successful delivery afterward doesn't clear them. Comparing timestamps shows what followed: if `last_success_at` is later than `last_error_at`, a delivery has succeeded since that failure.